# Worked example: moving a Cowork setup between third-party Claude Desktop installs

Dana uses a third-party (3P) deployment of Claude Desktop and is getting a new laptop. The behavior below dates from v4.23118.0 (2026-11-05).

**Step 1: export.** Her organization has set `claudeAiImport.exportEnabled`. That release widened the export to hold attached files, projects and their files, memory, scheduled tasks, saved skills, uploaded plugins, some preferences and local MCP servers. One of her project files contains an API key, and it goes into the export, because passwords or API keys inside those items are included. Her sign-ins and the MCP servers' variable values are left out.

**Step 2: import.** On the new laptop `claudeAiImport.enabled` is set. Dana confirms that the export is her own, and Import brings in projects, memory, scheduled tasks, saved skills, uploaded plugins and some preferences. Her memory and preferences take effect at once. The tasks, plugins and skills arrive turned off.

**Step 3: a scheduled task runs.** She turns on a weekly Cowork task that belongs to no project. With memory on, such a task can read what Cowork remembers, a capability added in this version. It does not save new memories.

**A different export.** Dana's administrator uses another feature from the same release: the "JSON config (redacted)" export in Setup on managed devices, meant for importing into the Admin Console. It masks the values of API key, token and header settings. URLs, arguments and text fields still need checking before the file is shared.